**What comes back after Claude searches the web**

An application calling Claude on Google Cloud's Vertex AI with the built-in web search tool receives more than plain text. The response is divided into several typed pieces, called blocks. Claude's commentary arrives as a `TextBlock`, and the query it ran appears in a `ServerToolUseBlock`. The search results sit in a `WebSearchToolResultBlock`, with each single result represented by a `WebSearchResultBlock`. Citations that back up Claude's statements come as `CitationsWebSearchResultLocation`.